Nadia, a solo architect, is considering a background assistant and wants to know what it would actually send her before she allows it onto her phone.

Claude Duet (research preview), a proactive agent, writes in her main thread, and with notifications on the messages also appear on her phone. There are four kinds. The morning brief looks across email and calendar, picks what most needs attention, and can start first steps like drafting replies for review. Task updates come through the day and include follow-ups on threads that have gone quiet. Messages about something it noticed come from checking her connected apps every few hours between tasks, so something urgent can arrive between checks. Approval requests show an important action it is about to take, like sending an email, and wait for her, although it won't always ask first.